**Who may run processes on an MCP tunnel host?**

As few people as the organization can manage. Limiting who runs processes on the Linux host is one of three precautions for a Claude Enterprise MCP tunnel on Docker Compose. The other two are omitting every `ports` entry from `docker-compose.yaml` and keeping the Compose-created Docker network free of unrelated containers. All three address the same risk: a process that gets to the stack's proxy also gets to the MCP servers behind it, since that service, `mcp-proxy`, performs no caller authentication.